**Must I hand-write a forwarding function for each tool on my MCP server?**

*There are about forty of them and I'm dreading it.*

No. The Anthropic SDK has client-side MCP helpers that convert an MCP server's tools into the runnable tools a self-hosted worker accepts in Claude Managed Agents (beta). Python has `async_mcp_tool()`, TypeScript has `mcpTools()`, and Go has `mcp.NewBetaTools()`. In Python, with `mcp_session` an initialized MCP `ClientSession`, the conversion is one line after the listing:

```python
from anthropic.lib.tools.mcp import async_mcp_tool

listed = await mcp_session.list_tools()
mcp_tools = [async_mcp_tool(tool, mcp_session) for tool in listed.tools]
```

The helpers need an MCP SDK installed next to the Anthropic SDK. For Python, that's `pip install "anthropic[mcp]" "mcp>=1.24"`. You still declare the tools on the agent as `custom` entries in a separate step.